**Lecture notes: what the Claude effort parameter touches**

*1. The idea.* Effort is a Claude Platform parameter that tells one Claude model how many tokens to spend on its response. A developer who wants a deeper answer, or a cheaper one, can keep the same model and change the level. Higher levels pay for capability with extra tokens. Lower levels hand back some capability in exchange for faster, less expensive responses.

*2. The scope.* Every token in the response falls under effort. That covers three kinds of output:

- text and explanations
- tool calls, including the function arguments inside them
- thinking, the reasoning Claude does before answering, whenever it is active

*3. First consequence: thinking is optional.* Since the parameter governs all output tokens, it does its job in requests that have thinking and in requests that have none. On models that offer adaptive thinking, effort is also the recommended way to set how deeply Claude thinks.

*4. Second consequence: agents change shape.* Dropping the level does more than trim prose. Claude issues a smaller number of tool calls, and the calls it does issue are terser. Anyone lowering effort in a tool-using application should review the tool traffic along with the visible text.

*5. The limit of the control.* Effort is a behavioral signal. It is not a strict token budget, so a level cannot be translated into a fixed token count. A low level is also no promise of zero thinking: given a sufficiently hard problem, Claude thinks at the lower levels too, only less than it would at the higher ones.

*Point to remember for the exam:* "effort only matters when thinking is on" is false, and so is "`low` effort means no thinking."